**A customer who joined through Sign in with Claude just closed their account with us. We normally archive profiles forever. Is that a problem?**

Yes. Sign in with Claude, a beta service, comes with Anthropic's Linked Identity Terms, and Section 2 of those terms covers what they call Sign-In Data, such as the person's name and email address. You must delete that data within 30 days after the user's account with you closes, or at the user's request. An archive that keeps the name and address indefinitely breaks that rule. There is one exception: you may keep Sign-In Data when law requires you to keep it. Note that the account in question is the user's account in your product.